Two nested type switches stand between a raw stream event and the characters that a Go program writes to the screen. In the Anthropic Go SDK, the outer one examines `event.AsAny()` and the inner one examines the matched event's `Delta.AsAny()`. A delta here means an incremental piece of a content block. The outer case to match is `anthropic.ContentBlockDeltaEvent`, and the inner case, whose `Text` field is printed, is `anthropic.TextDelta`.

```go
event := stream.Current()
switch ev := event.AsAny().(type) {
case anthropic.ContentBlockDeltaEvent:
	switch d := ev.Delta.AsAny().(type) {
	case anthropic.TextDelta:
		fmt.Print(d.Text)
	}
}
```